Web searches and page fetches made through the built-in tools of Claude Managed Agents do not originate from your container, even when you host the sandbox yourself. They execute on Anthropic's servers whether the environment type is `cloud` or `self_hosted`. If you want an agent to have no such access, disable the tools in the agent toolset. If you want to narrow it, set `allowed_domains` or `blocked_domains` there. The tools concerned are `web_search` and `web_fetch`.